**Sending a single space cleared my Slack channel's instructions in Claude Tag. Why does the same trick fail on a Bundle?**

The two kinds of instructions accept different values. For a Slack channel or workspace, text with no visible character, such as only white space, clears the instructions. For a Bundle, Update Bundle treats non-empty text with no visible character as invalid and returns `400`.

A Bundle's instructions are cleared with an empty string or `null` in the `instructions` field. Prefer the empty string, because some clients leave a `null` field out of the request, and a missing field changes nothing:

```json
{
  "instructions": ""
}
```

Both behaviors are part of the Claude Tag API, currently a beta that only Claude Enterprise organizations can use.